**Q: I've always put my slash commands in a `commands/` folder. That's still the recommended way for a new Claude Code plugin, right?**

Not for new plugins. In a Claude Code plugin, `commands/` holds flat Markdown files, which are the older form of skills. A new plugin should use `skills/`, where each skill is a directory containing a `SKILL.md` file. For example, `my-first-plugin/skills/hello/SKILL.md` could contain:

```markdown
---
name: hello
description: Greet the user with a friendly message
disable-model-invocation: true
---

Greet the user warmly and ask how you can help them today.
```

You still run the skill with a slash command. The command combines the plugin name and the skill name, so this one is `/my-first-plugin:hello`. The `disable-model-invocation: true` line means Claude doesn't run the skill on its own.